A regional newspaper wants to pick up the Claude costs for all of its reporters who use a fact-checking tool. The tool already keeps one Claude Platform user profile per reporter, so the developer sketches a loop that asks the paper's billing manager to approve each reporter's profile in turn.

The loop cannot work. Linked billing (beta) bills Claude API requests to a customer's Claude organization through a connection between that organization and a user profile, and only one profile can link each organization.

Anthropic recommends creating one more profile that stands for the customer's organization and linking that one. The developer creates a profile for the newspaper, and someone with the Admin or Billing role in the paper's Claude organization approves it once. Requests that the paper pays for send the newspaper's profile ID. The reporters' profiles remain usable for requests that the tool's maker pays for.